Pointing a self-hosted Claude Managed Agents worker at the Claude Platform on AWS endpoint fails if its credential is an environment key from the Claude Console, since such keys don't work there. Switching to OAuth is no fix either, because the platform doesn't support OAuth authentication. Two options remain for the worker, matching the two methods the platform supports for requests generally: an API key, which for a worker must be generated in the AWS Console, or AWS IAM through SigV4.